**Does `type: "found"` guarantee at least one label?**

*My export code takes the first element of `labels` whenever the Compliance API says `found`. It just crashed on an empty array. Isn't that contradictory?*

An empty array is a valid response. In the `purview_sensitivity_labels` object, which carries a file's Microsoft Purview sensitivity labels, a `type` of `found` means that `labels` holds the labels Anthropic found, with a maximum of 16. That array may have no entries:

```json
{"purview_sensitivity_labels": {"type": "found", "labels": []}}
```

It may also be incomplete, so don't read it as proof that the file carried only those labels. Loop over the entries instead of indexing the first, and expect anywhere from zero to 16. Labels in the Compliance API are in beta for Claude Enterprise organizations.